A translation agency prototyped its terminology assistant on the Claude API: Claude reasons about a sentence, queries a glossary, and proposes a wording. The agency now wants to run it through Microsoft Foundry, while a partner office works on Google Cloud, and the developer asks whether reasoning around tool calls is offered there too.

The feature is called thinking with tool use, and it is stable on every platform in this list:

- Claude API
- Amazon Bedrock, including bedrock-runtime
- Claude Platform on AWS
- Claude Models on Google Cloud, in both the Anthropic managed and the Google managed form
- Microsoft Foundry

Both offices can therefore rely on a stable feature. Thinking with tool use is also eligible for zero data retention (ZDR), although restrictions apply to Covered Models.